On a Monday, Nadia, an IT lead at a publishing house, finds that she can neither add a new workspace nor edit an old one. Both attempts return HTTP status 403, and she worries that the setups her editors rely on have stopped working.

The beta Environments API of the Claude platform has two error codes for this, both with HTTP status 403. `environment_create_disabled` means Anthropic has turned off creating environments for the organization. `environment_update_disabled` means Anthropic has turned off updating environments for the organization.

In both cases existing environments still work as they are, so Nadia can tell her editors to carry on. The `error_code` value shows her which action is switched off, and both restrictions are set by Anthropic at the organization level.